**Q: A colleague is using Claude Desktop with their API account, and we never deployed any configuration to that laptop. I thought an admin had to set that up first. How did they do it?**

No administrator setup is needed. On a device with no Claude Desktop configuration, the standard sign-in screen in Claude Desktop 3.1623.1 or later also links to a screen titled **Use your Claude API account**. From there, a user can click **Sign in with Claude Console** or enter an API key.

This option depends on the device being unmanaged. Claude Desktop doesn't offer or accept the Claude API account sign-in where an MDM profile, a registry policy, or the root-owned configuration file on Linux manages the configuration.